"Also shipped this week: December 14–18" is a post in Anthropic's Claude changelog, dated Dec 19, 2026. It lists updates in two groups, one for developers and one for admins. The post's summary picks out three highlights: developers can use the keyboard to select text and open links in Claude Code's fullscreen mode, developers can bring back older messages in VS Code, and admins can set up company sign-in for Claude Code through their organization's LLM gateway.